For Enterprise Frontier Safeguards (EFS), Anthropic's Zero Data Retention beta for eligible organizations using Claude's most capable models, two platforms have their own access routes:

- **Amazon Bedrock:** access comes through AWS.
- **Claude Models on Google Cloud (Google managed):** access comes through the customer's Anthropic account team.

The Google Cloud route described here is for the Google managed variant, which is distinct from Claude Models on Google Cloud (Anthropic managed).